**What's the reasoning behind null meaning "block everything"?** *After years of Python, I read `None` as "feature disabled", so the Claude browser toolset surprised me.*

It guards against a configuration slip. The browser toolset, in beta in the Python and TypeScript SDKs, takes a URL policy: a function the SDK calls to allow or refuse the URL in each `navigate` call. Suppose your code looks that function up from configuration and the lookup comes back empty. If the empty value meant "no checks", URLs would go unchecked by accident. So `url_policy=None` (TypeScript `urlPolicy: null`) makes the SDK refuse every `navigate` to a URL.

The safeguard doesn't extend to a missing option. Omitting it, or passing `undefined` in TypeScript, leaves it unset, and then the SDK checks no URL.